`setRawDataResolution` sets the resolution of raw video in the Zoom plugin's capture guide for the Windows Meeting SDK. It is called on `videoHelper`, the renderer helper, and the example passes `ZoomSDKResolution_720P`. The options are 90P, 180P, 360P, 720P and 1080P. The guide says to set the resolution before subscribing, and notes that higher resolutions give better quality while using more CPU and bandwidth.

```cpp
videoHelper->setRawDataResolution(ZoomSDKResolution_720P);
// Other options: ZoomSDKResolution_90P, 180P, 360P, 720P, 1080P
```